The Ordinal connector for Claude handles content planning inside a workspace on Ordinal, a LinkedIn-first social media platform for B2B teams. Through it, Claude can capture ideas, search the content calendar, organize posts with labels and review a post's version history. Its tool list includes `ordinal_create_idea`, `ordinal_manage_idea`, `ordinal_manage_labels`, `ordinal_list_post_versions` and `ordinal_get_post_version_content`.